**Don't make the second tool sit through the pause**

A moving company's quoting bot runs a slow truck-packing estimate and a fast calendar lookup. The developer pauses on any request from Claude to wait, so when a calendar lookup arrives in that same response, its answer is stuck for minutes.

An async tool loop on the Claude Messages API doesn't hold a `wait` call (leave it unanswered until a running job finishes) when another tool call shares the response. Every call is answered at once, because a hold would delay the other tool's first result. Anthropic's Python tutorial achieves this by starting the limit at 0 and raising it only for wait-only responses:

```python
limit = 0
if all(call.name == "wait" for call in calls):
    limit = MAX_WAIT_SECONDS
```

The following `take_finished(limit)` then collects only results that are already finished, and those go in the same message. Async tools need a supporting model.